**Skills aren't appearing in my self-hosted Managed Agents sandbox. I'm using `AgentToolContext`. What should I check first?**

Confirm that it has both `client` and `session_id`. In a self-hosted Claude Managed Agents session, the skills download is performed on your side by `EnvironmentWorker` or `AgentToolContext`, and fetching skills requires those two values together.

Next, make sure you're looking in the right directory. Skills are placed in `{workdir}/skills/`, under the working directory.

If you came from a `cloud` environment, this step is easy to overlook, since skills are downloaded automatically there with nothing for you to wire up.